**My assistant is second-guessing the safety system in front of users**

*So here's an awkward one. A prompt got declined, we told the model about it on the next turn, and it replied that the decline was probably a mistake. Can I tone that down?*

You can make it less frequent. Claude Opus 5.6 might say that a refusal looks mistaken when an application tells it about the refusal and carries on with the conversation. The lever is the text your application uses to report what happened after a `stop_reason: "refusal"` response. Anthropic's documentation suggests wording for describing a refusal to the model, and using that wording in place of your own phrasing reduces these remarks. Expect a reduction only; the wording isn't a guarantee that Claude Opus 5.6 never comments.